**`tools.custom.input_schema`**

`tools.custom.input_schema` is a read-only attribute of the `anthropic_beta_agent` data source in the Anthropic Terraform provider, which is in public beta. The data source retrieves a Claude Managed Agents agent, and this attribute holds the JSON Schema for the input parameters of one of the agent's custom tools.

```
input_schema (String) JSON Schema for custom tool input parameters.
```

Its type is String. It is not a nested attributes object, unlike the neighbouring `permission_policy`, which is typed as Attributes.